During a screen-shared demo, a developer at a coworking-space booking company scrolls past a terminal that shows a value starting with `whsec_`. Forty guests saw it. That value is the signing secret for the endpoint where Claude Managed Agents posts notifications, and she wants it replaced.

Managed Agents webhooks support secret rotation. It is done in the Console at Manage -> Webhooks, the same page that is used to register an endpoint. No script can do this for her, because there is no programmatic endpoint-management API yet.

The server side has to follow. Every delivery is HMAC-signed, and the SDK's `client.beta.webhooks.unwrap()` verifies signatures with the secret that it reads from the `ANTHROPIC_WEBHOOK_SIGNING_KEY` environment variable. After rotating, she puts the new secret in that variable wherever her handler runs.